Claude's context window is the space, limited in size and measured in tokens, that holds the material a request gives Claude. Any documents and search results an application sends are placed there. Length matters, because a long PDF occupies many tokens of the window. A developer building on the Messages API who attaches a lengthy report and a batch of search results is spending context window tokens on each of them.